Claude Enterprise (claude.ai) organizations authenticate usage and cost requests with an Analytics API key. That key opens two routes: the Usage and Cost Analytics API, which is in beta, and the cost and usage endpoints of the Claude Enterprise Analytics API, which are legacy. The legacy Usage and Cost API, with its endpoints `/v1/organizations/usage_report/messages` and `/v1/organizations/cost_report`, is not available to these organizations.